**Briefing: the Bruno plugin in the Claude marketplace**

Bruno is a plugin in the Claude marketplace, listed at claude.com/marketplace/plugins/bruno. It is meant for people who keep Bruno API collections and want to work with them from Claude. The listing describes the plugin in two sentences: "Discover, inspect, edit, and run your Bruno API collections from Claude. Requests, folders, and environments stay as plain files on your machine."

*What it does.* The first sentence names four actions that a user can take on Bruno API collections from Claude. The user can discover collections, inspect them, edit them, and run them. The plugin therefore covers changing and running a collection as well as viewing one.

*Where the material is kept.* The second sentence concerns storage. Three kinds of item are named: requests, folders, and environments. According to the listing, all three remain on the user's own machine, and they remain there in the form of plain files.

*What comes with it.* Under the heading "What's included," the marketplace page shows one component. It is a connector, it carries the same name as the plugin, Bruno, and it is labeled "Runs on your computer."

Two parts of the arrangement are thus local to the user: the Bruno connector runs on the user's computer, and the collection files stay on the user's machine. The page offers the plugin through an "Add to Claude" link.